**What state survives a move from hosted to self-hosted Claude Managed Agents?** *I'm estimating cutover day and assumed memory stores and vault credentials sync across, since it's the same product.*

None of it syncs. A self-hosted server has a database of its own, and that database is empty at the start. There is no import path for resources from the hosted service, and past sessions can't be brought over either.

Plan time to create four kinds of resources again on your server: agents, skills, vault credentials, and memory stores. Once they exist, go through your client and swap every hosted ID for the ID of the recreated resource.